# Questions and answers: which endpoint does the gateway call?

These answers cover two upstream providers in a Claude apps gateway's `gateway.yaml`: `vertex`, for Google Cloud's Agent Platform, and `foundry`, for Microsoft Foundry.

**Do I write a URL for Microsoft Foundry?**
Normally you don't. The gateway builds the endpoint from the `resource` field, so the entry below sends requests to `https://example-foundry.services.ai.azure.com`.

```yaml
upstreams:
  - provider: foundry
    resource: example-foundry
    auth: { use_azure_ad: true }
```

**When does a `foundry` upstream need `base_url`?**
Set it for a sovereign cloud such as Azure Government. The field is optional and overrides the derived endpoint.

**How do I reach the Agent Platform over Private Service Connect?**
Override the aiplatform endpoint with `base_url` on the `vertex` upstream, substituting your endpoint's name:

```yaml
upstreams:
  - provider: vertex
    region: us-east5
    project_id: example-prod
    auth: {}
    base_url: https://us-east5-aiplatform-<endpoint-name>.p.googleapis.com/v1
```

**Can I stop tracking which regions offer which Claude models?**
On a `vertex` upstream, set `region: global`. That selects the global endpoint in place of a regional one, and Google sends each request to a region that is available.

```yaml
upstreams:
  - provider: vertex
    region: global
    project_id: example-prod
    auth: {}
```

**What if every request should go to one region?**
Name that region, as in `region: us-east5`. A specific value pins all of the upstream's requests to it. Models publish to specific regions, so check the model card in Model Garden to see that yours is supported.